Existing encrypted data can only be decrypted with the key config that it was encrypted under, and that dependency limits what can be edited later. For this reason, the first workspace to reference an organization's CMEK external key config effectively freezes the config's provider fields, the KMS provider identity and auth coordinates. In Anthropic's beta Terraform provider, this restriction applies to the `anthropic_external_key` resource.